**Q: What does "No project document found" from the Compliance API mean? Does it cover every file in a project?**

It covers only text project documents, whose IDs look like `claude_proj_doc_...`. Project files are not covered by this error. The response is a 404 of type `not_found_error`, and it means the document ID does not exist or the document has been deleted.

You'll see one of two bodies. The document content and metadata endpoints return:

```text
No project document found with the provided id.
```

`DELETE /v1/compliance/apps/projects/documents/{document_id}` returns:

```text
No project document found with the provided id, or it has already been deleted.
```

To see what the project holds now, call `GET /v1/compliance/apps/projects/{project_id}/attachments`.